**Finance wants our Claude spend down. We classify support tickets, and nobody reads the labels until the next day. Is there a cheaper way to send the same requests?**

Yes. The Message Batches API in Claude Platform runs Messages API requests at 50% of standard prices. The trade-off is that processing is asynchronous: you submit a group of requests to `POST /v1/messages/batches` and collect the answers later, instead of getting each reply in the same call. Most batches complete within 1 hour and the maximum is 24 hours, which fits labels that are read the next day. In the Java SDK, the endpoint is reached through `client.messages().batches()`. Work that needs an immediate reply belongs on the regular Messages API at standard prices.